**The `scheduled-trigger` subkind (TypeScript Agent SDK)**

`scheduled-trigger` is a value of `subkind` on a `task-notification` origin, the provenance record of a message delivered without a fresh user prompt. In the TypeScript Agent SDK it marks a cloud scheduled task's stored prompt, delivered because one of the task's triggers fired: its schedule, its API trigger, its GitHub trigger, or **Run now**. A prompt your application declares as a scheduled run (SDK v0.3.280 or later) carries it too. Claude Code frames such a message to the model as the session's assigned task, using a different notice from other task notifications. `subkind` requires Claude Code v2.1.213 or later.

```typescript
origin: { kind: "task-notification", subkind: "scheduled-trigger" }
```